# Setting up a new Windows machine for Claude Code: a conversation

Dana was helping Omar configure a Windows laptop with WSL and VS Code. Both used Claude Code 2.1.349, which came out on December 16, 2026.

**Omar:** Auto mode, the permission mode I use, acts as if I have uncommitted work, but my tree is clean.

**Dana:** Where does your `git` come from? On Windows, that release made auto mode assume uncommitted work whenever `git` comes from Cygwin or MSYS2. Move Git for Windows to the front of `PATH` and it can check.

**Omar:** In WSL, the sandbox won't read a folder that I listed in `allowRead`.

**Dana:** Your entry is `"/home/omar/shared "`, which ends in a space. Version 2.1.349 changed `allowRead` and `allowWrite` on WSL, Linux and macOS so that a path like that opens only the exact name. Remove the space.

**Omar:** A plugin in my own `enabledPlugins` list never downloaded either.

**Dana:** Startup stopped fetching those in two cases: when the project is the only place that declares the plugin's marketplace, or when the project sets custom environment variables. Use `claude plugin install` to get it.

**Omar:** Last thing. The chat in VS Code looks narrow.

**Dana:** You're on the new look, so use the option that the release added:

```json
{
  "claudeCode.transcriptWidth": "full"
}
```

The chat will fill the panel. In the new look, the plan tab was tied to that same setting, so your plans can be wider as well.